A plant's quality team suspects a coating vendor caused a run of defects but has not established it, and the purchasing manager still wants to see what other sources exist. The signal reaches sourcing as a supplier-caused flag, the record from the `root-cause-capa` skill saying that a supplier caused a quality escape, and this one arrives with `confidence: low`. The supplier-quote-request skill in the Claude for Manufacturing plugin (anthropics/claude-plugins-official) lets the work proceed, but as an exploratory alternate-source search. Claude is told to label it as exactly that, and not to present it as a response to an established supplier failure. The flag must still already be approved; the skill checks that gate rather than assuming it.